**The version `content` endpoint in a security review**

The `content` endpoint of the Plugins API returns a plugin version's archive so that reviewers in a Claude Enterprise organization can inspect its files.

```http
GET /v1/organizations/plugins/{plugin_id}/versions/{served_version_id}/content
```

For each flagged plugin, fetch the served version this way. Substitute another version's ID to fetch an unserved version that meets one of the job's flagging tests. Since the files of a version never change, one that was reviewed earlier can be skipped, except when its `content_scan` has changed since that review.